**Q: I've already made my read-only lookups concurrent in a Claude agent. Tool time still dominates. What else is there?**

Several more levers target the time between model calls. Start independent read-only tool calls as each one finishes streaming instead of holding them until the full response arrives. Cache results for calls that repeat. Put timeouts on slow tools. If one of your custom tools takes minutes, that is the case for async tools, and with those you need to handle the tool output safely.

Be careful with any tool that has side effects or must run in a particular order, such as one that writes a record a later call depends on. Skip this work for near-instant tools and spend it on the slow ones.